When should updated tool definitions be rolled out during a move to Claude Sonnet 5.6? The right moment is the start of a fresh conversation. A conversation already under way may hold thinking blocks, and the Claude API checks that the tools preceding any returned thinking block are the same as before. A request that fails this check gets the "bound to a different conversation" 400 error by default on Claude Sonnet 5.6. That is why any tool-changing migration fix belongs in new conversations.